**What is the Phished entry in the Claude Marketplace?**

Phished is a connector listed in the Claude Marketplace on claude.com. Phished's listing sums it up in one line: "Phished's entire ZIR app at your fingertips directly in Claude." The connector is built on the Phished MCP server, which links Claude directly to a user's Phished tenant and lets the user control that tenant. The listing has an "Add to Claude" link and names the tools the connector offers, among them create-recipient, create-simulation-template, create-domain and delete-landing-page. Phished says in the listing that the server gives access to all endpoints in its API.